**Our batch script exports a token from `ant` once at startup and then loops for ages. I thought OAuth tokens renewed themselves?**

Not when they're handed over through an environment variable. The token that `ant auth print-credentials` prints is short-lived, and a copy sitting in `ANTHROPIC_AUTH_TOKEN` isn't auto-refreshed.

The Anthropic CLI command does the refreshing: `print-credentials` refreshes the token if needed each time it runs. A long-running script must therefore call it again before the current token expires, for example by repeating this line at the top of each loop pass:

```sh
set -a; eval "$(ant auth print-credentials --env)"; set +a
```

Keep `ANTHROPIC_API_KEY` unset, since an API key wins over the token.